A repository's committed `.claude/settings.json` is able to add an approval step for cross-machine messages in Claude Code, and it has no power to remove that step. The file's choice can still be beaten, since a value passed with the `--settings` flag, or one from another source of higher precedence, can override a `true` written there. These precedence rules belong to `isolatePeerMachines`, which makes Claude Code ask you before a `SendMessage` message leaves for a cloud session or a session on another machine.